Enterprise Frontier Safeguards (EFS), Anthropic's beta Zero Data Retention (ZDR) offering that uses your own bucket, treats Claude Opus 5.6 differently on two platforms: Amazon Bedrock and Claude Models on Google Cloud (Google managed). On both, EFS might not write this model's data to your bucket, and eligible customers can qualify for ZDR on the model with no bucket. On Google Cloud, ask your Anthropic account team to confirm ZDR for Claude Opus 5.6 before depending on it, even if you have a bucket.